The background drain that a webhook-woken Claude Managed Agents self-hosted worker starts is still running after the handler has acknowledged the delivery. It is the loop that claims queued work items and services them, so the process has to be kept alive until it finishes. In Python, hold on to the task returned by `asyncio.create_task(drain())` if your framework may garbage-collect it.

```python
background_tasks = set()

# inside the webhook handler; drain() empties the work queue
task = asyncio.create_task(drain())
background_tasks.add(task)
task.add_done_callback(background_tasks.discard)
```